**Q: Where do I find batch processing in the Claude Rust SDK? I've only ever sent single messages.**

The Message Batches API hangs off the messages resource. Call `client.messages().batches()` and you get a handle whose methods cover the life of a batch, which is a group of requests submitted together and collected later:

```rust
let batches = client.messages().batches();
let mut batch = batches.create(requests).await?;
batch = batches.retrieve(&batch.id).await?;
let mut results = batches.results(&batch.id).await?; // once processing has ended
```

`create` submits the requests, `retrieve` fetches the batch's current state, and `results` reads the outcomes. A fourth method, `cancel`, is called as `batches.cancel(&batch.id).await?`. Every method except `create` takes the batch ID.